**`anthropic.BetaMCPToolUseBlock`: three fields to read**

`BetaMCPToolUseBlock` represents a call to an MCP tool in a response from the Claude API's beta MCP connector. In the Anthropic Go SDK it is one of the blocks in `response.Content`, and a type switch on `block.AsAny()` reaches it. `ServerName` gives the MCP server, `Name` the tool, and `Input` the input of the call.

```go
for _, block := range response.Content {
    switch b := block.AsAny().(type) {
    case anthropic.BetaMCPToolUseBlock:
        fmt.Println("call:", b.ServerName, b.Name, b.Input)
    }
}
```